Conversations in a wedding-planning assistant run for months, and the developer has written her own routine to condense old turns. Her Python app reaches Claude on Amazon Bedrock's `bedrock-runtime` endpoint.

Compaction on demand summarizes a conversation when asked. On this endpoint it is in beta, limited to supported models, and reached through the InvokeModel API, not the Converse API. Resumable Messages is likewise available in beta through InvokeModel. The Anthropic Python SDK calls InvokeModel and places betas in the request body. For Claude Opus 4.6, install `"anthropic[bedrock]<2"`:

```python
from anthropic import AnthropicBedrock

client = AnthropicBedrock(aws_region="us-west-2")

response = client.beta.messages.create(
    model="global.anthropic.claude-opus-4-6-v1",
    max_tokens=16000,
    betas=["compact-2026-09-04"],
    messages=[
        {"role": "user", "content": "List the vendors we need."},
        {"role": "assistant", "content": "Venue, caterer, and florist."},
        {"role": "user", "content": "Now suggest a booking order."},
    ],
    compaction={"type": "summarize"},
)
```

That beta name belongs to compaction; a different beta needs its own name and parameter.